**My questions in Claude's "Ask Your Org" project get vague answers. How should I be phrasing them?**

Four habits improve results in enterprise search (Team and Enterprise plans). First, name the sources: replace "Find information about the product launch" with "Search Slack and Google Drive for discussions about the Q4 product launch." Second, give a date range, as in "Summarize emails from last week about the budget review." Third, combine several sources in one request, such as "Compile information from SharePoint documents, Slack discussions, and meeting notes about our hiring process." Fourth, for thorough research, split the work into steps by having Claude search one source at a time and then synthesize the findings.